**Why would self-hosting change the Zero Data Retention answer for Claude Managed Agents? It's the same product either way, isn't it?**

What changes is who holds the data. Sessions in Claude Managed Agents (beta) accumulate conversation history, sandbox state, and outputs, and storing those server-side is the reason the product is not currently eligible for Zero Data Retention (ZDR). With self-hosted Claude Managed Agents, the whole service runs on your own infrastructure and you store that session data yourself. That deployment, under Legacy ZDR, is the only exception to the ZDR ineligibility. It is an exception for ZDR alone: Managed Agents remains not eligible for HIPAA across all of its sub-features.